# House Style for Prompt Edits Made During Claude Eval Hill-Climbing

This guide governs the analyzer, the person or session that reads failures and proposes each round's change while a Claude-powered app is tuned against a fixed eval.

**Draw on train transcripts only.** The eval has a train split for analysis and a held-out test split for the headline score. The result is credible only while that wall stands, so test transcripts stay closed and test-case content never shapes an edit.

**Describe the behavior, not the case.** For a hypothetical recipe assistant:

- Weak: pasting the failed lasagna question and its ideal answer into the prompt.
- Better: "When a user names an ingredient they lack, offer a substitute before listing the steps," with the motivating traces cited in `change.md`.

**Size the edit by frequency.** Count the cases that show the behavior. One striking failure does not justify rewriting the whole prompt, and overgeneralizing from a single case is the most common way to push the score down.

**Test one hypothesis per round.** A patch may alter several spots when all of them serve the same explanation of why cases fail. Unrelated edits go in separate rounds; bundled together, they hide which one helped and which one should be reverted.

**Remove fluff every round.** A line like "be thoughtful and helpful" is vague and cannot be falsified. Without a de-fluff pass, such advice settles into the prompt over the rounds, costing tokens and diluting the instructions that do the work.

**Leave restricted content alone.** Whatever the app owner placed off-limits when the scope was agreed stays untouched. If an edit lifts the score by violating a stated constraint, it does not qualify as an improvement.